The `pages_and_interfaces` element of `BUILD_PLAN_TEMPLATE.md`, in the archived anthropics/riv2025-long-horizon-coding-agent-demo repository, describes every page or view in the planned application. For each page it asks for the layout structure (header, sidebar, main content areas), the components and their behavior, user interactions (click, drag, keyboard shortcuts), and empty, loading and error states. The template tells authors to be specific about UI behavior, since the demo's agent builds exactly what is described.